**Q: We run Claude Desktop against our own cloud provider, and I manage it. Is there a way to tell Auto mode which of our systems are trustworthy and add our own block rules?**

Yes. Claude Desktop on 3P (third-party mode) has a managed-configuration key for this, `autoModeRules`, available since version 6.28899.2. Auto mode is the mode in which Claude decides which actions need approval. The key tells it what your organization trusts and adds rules for what it blocks and what it allows.

`autoModeRules` is an object, and you write it as you would write the value of `autoMode` in Claude Code's settings. The value can be at most 16,384 characters long. A model applies these rules, so use `disabledBuiltinTools` when a tool must be blocked for certain.